A small brewery's assistant can read tank temperatures, reorder malt and dump a batch. The developer keeps a hard-coded Python list of risky function names to decide which requests need the head brewer's nod.

In Claude Managed Agents that decision arrives with the request. Each `agent.custom_tool_use` event, the agent's call to a tool that the client runs, has an `evaluated_permission` field of allow, ask or deny. Its `name` and `input` identify the tool and arguments. The developer writes the functions that run the tool and collect approval, such as `call_tool(name, input)` and `approved_by_user(name, input)`.

```python
if event.type == "agent.custom_tool_use":
    match event.evaluated_permission:
        case "allow":
            output = call_tool(event.name, event.input)  # then send user.custom_tool_result
        case "ask":
            approved = approved_by_user(event.name, event.input)  # then send user.tool_confirmation
    # deny: do nothing, the server answers the call
```

Permission policies on custom tools first appeared in version 2.19.0 of the `anthropic` Python SDK.